**Are Fable and Mythos real options, or is it just Opus, Sonnet and Haiku?**

*I thought Claude had three families. Someone's config has `claude-fable-5-2` as the Messages API model. Typo?*

Not a typo. The Messages API supports Fable and Mythos models in addition to the three families you know. The supported model IDs are:

- **Fable:** `claude-fable-5-2`, `claude-fable-5-1`, `claude-fable-5`
- **Mythos:** `claude-mythos-5-2`, `claude-mythos-5-1`, `claude-mythos-5`, `claude-mythos-preview`
- **Opus:** `claude-opus-5-6`, `claude-opus-5-5`, `claude-opus-5`, `claude-opus-4-8`, `claude-opus-4-7`, `claude-opus-4-6`, `claude-opus-4-5-20251101`
- **Sonnet:** `claude-sonnet-5-6`, `claude-sonnet-5-5`, `claude-sonnet-5`, `claude-sonnet-4-6`
- **Haiku:** `claude-haiku-5-5`, `claude-haiku-4-5-20251001`

That is 20 IDs, each passed as the request's `model` value. Two of them include a date suffix, `claude-opus-4-5-20251101` and `claude-haiku-4-5-20251001`. Be aware that Claude Opus 4.5 is deprecated on Anthropic-operated platforms.